`computer-use-2025-01-24` is the beta header that accompanies computer use on Claude Haiku 4.5, and it is dropped when moving to the Claude Haiku 5.5 toolset. The `tools` entry then becomes:

```json
{ "type": "computer_toolset_20260801" }
```

The remaining request and agent-loop changes are those required for migrating from `computer_20251124`. The toolset has zoom on by default, so an environment without zoom support needs `"configs": {"zoom": {"enabled": false}}` added.